**Q: I've used Claude Code for months and trust it. Any real reason not to turn off permission prompts entirely on my laptop?**

There is. The mode you're thinking of is `bypassPermissions`, and it should be used only in isolated environments like containers or VMs where Claude Code can't cause damage. An everyday laptop session outside a container or VM doesn't fit that description.

In `bypassPermissions` mode, Claude Code skips permission prompts, and that includes prompts for writes to protected paths such as `.git` and `.claude`. The mode is also not quite "everything off". The actions that no mode auto-approves remain an exception, and the cross-session messaging safeguards still apply. If fewer interruptions is the goal, `auto` mode runs without routine prompts while a background classifier checks actions such as shell commands against your request.